**Q: An `mcp_tool` hook in Claude Code wants a `server` value. My server is bundled in a plugin. Do I just put the key from `.mcp.json`?**

Use the scoped name instead. A plugin-bundled MCP (Model Context Protocol) server registers in Claude Code as `plugin:<plugin-name>:<server-name>`. For a `database-tools` server in a plugin named `my-plugin`, that is:

```
plugin:my-plugin:database-tools
```

That name belongs wherever a configured server name is expected, and an `mcp_tool` hook's `server` field is one such place. Don't confuse it with the callable name of a tool on that server, which uses underscores, as in `mcp__plugin_my-plugin_database-tools__query`. The colon-separated form identifies the server, and the underscore form identifies one of its tools.